A veterinary clinic's appointment assistant is tuned from three places: a developer's interactive session, a long-lived SDK session, and a one-shot headless `-p` job. All three use `/claude-api hillclimb`, the loop that changes a Claude-powered app, re-runs a fixed eval and compares scores. The team wonders whether the eval should be launched identically everywhere.

The launch depends on how long the session lives. In the interactive session, the eval runner goes out as one `Bash` call with `run_in_background: true`, plus a `timeout` that covers the run. An SDK session that stays open does exactly the same. The one-shot `-p` job is the exception. Background work is stopped when that run ends, so a backgrounded eval would be cut off. There the eval runs in the foreground, and since the job is headless, there is no conversation to keep free anyway.